No sub-feature of Claude Managed Agents escapes one data handling rule, whether a session's tools run in an Anthropic-managed cloud sandbox or on hosts you operate through your own worker. That includes self-hosted sandboxes, the beta feature for running tool calls in infrastructure you control. The rule concerns HIPAA: Managed Agents, across all of its sub-features, is not eligible.